**We're about to fork Anthropic's On-Call Kit, and a colleague says it's fine if our copy drifts away from the original. Is that the intended use?**

Your colleague has it right. The README of the On-Call Kit (anthropics/oncall-kit) gives the project's status as reference code: "Fork it and it becomes your team's code." The fork is expected to diverge as your team's playbooks grow, the playbooks being the incident-handling guidance that setup drafts from your own history and that your team reviews. The repository is also labeled a reference implementation that is not maintained and not accepting contributions. The README singles out one file as worth diffing against upstream occasionally: `CLAUDE.md`, the safety rules.